A platform engineer wants an internal assistant that knows about library versions released last week. His colleague in strategy wants an agent that prepares meeting notes using what rival firms have published lately.

Both requests match use cases that Anthropic listed on May 7, 2025 for web search on the Anthropic API, the tool that gives Claude access to current information from across the web. Under developer tools, Anthropic described enabling Claude to reference the latest API documentation, GitHub releases, and technology updates. Under productivity, it described agents that incorporate the latest company reports, competitive intelligence, or industry research.

Each project benefits from real-time data and specialized knowledge. In both cases the builder enables the web search tool when making requests to the Messages API, with no separate search infrastructure to manage.